Storing an empty response, meaning one with no blocks in `content`, ahead of a late tool result is legal on the Claude Messages API. The request is accepted, so no error flags the problem. The hazard in async tools, which let an application mark a slow call `"running"` and send its result afterward, lies in what Claude does next: it might call `wait`, the tool it uses when it has nothing to do until a result arrives, and not report the result that it was just sent. Leave empty responses out of `messages`.